**Troubleshooting entry: a half-remembered Java call to the Claude API**

*Situation.* A developer retyped a small Anthropic Java SDK program from memory, and it doesn't build or run. Compare it with this working `QuickStart.java`, which needs JDK 25 or later and usually sits in `src/main/java/`:

```java
import com.anthropic.client.okhttp.AnthropicOkHttpClient;
import com.anthropic.models.messages.Message;
import com.anthropic.models.messages.MessageCreateParams;
import com.anthropic.models.messages.Model;

static void main() {
    var client = AnthropicOkHttpClient.fromEnv();

    var params = MessageCreateParams.builder()
        .model(Model.CLAUDE_OPUS_5_6)
        .maxTokens(1000)
        .addUserMessage("Explain tides to a ten-year-old.")
        .build();

    Message message = client.messages().create(params);
    for (var block : message.content()) {
        block.text().ifPresent(textBlock -> IO.println(textBlock.text()));
    }
}
```

*Check the imports.* Two packages are involved. `AnthropicOkHttpClient` is in `com.anthropic.client.okhttp`. The other three types, `Message`, `MessageCreateParams` and `Model`, share `com.anthropic.models.messages`.

*Check the order of work.* Everything happens inside `static void main()`, in three statements plus a loop. `fromEnv()` produces the client, the builder chain sets Claude Opus 5.6, a 1000-token limit and the question before `.build()`, and `client.messages().create(params)` returns the `Message`.

*Check the printing line.* Count the calls to `.text()`; there should be two. The first is made on the content block and leads into `.ifPresent(...)`. The second is made on `textBlock` inside the lambda and supplies the words that `IO.println` writes. A version that prints `block.text()` directly has skipped the second call.

*Check the launch command.* With Gradle, `gradle run` is enough, because `build.gradle.kts` sets `mainClass = "QuickStart"`. With Maven, the class name goes on the command line:

```bash
mvn compile exec:java -Dexec.mainClass=QuickStart
```